# Code review: a batched claim adjudicator on the Claude API (Python SDK)

The change under review submits one Batch API request per claim to Sonnet. `client` is an `anthropic.Anthropic()` instance, `SONNET` is the model ID, `manual` is the shared policy text, and `terminal_tools` are the tools that record a verdict.

```python
batch = client.messages.batches.create(requests=[
    {
        "custom_id": c["id"],
        "params": {
            "model": SONNET,
            "max_tokens": 16_000,
            "thinking": {"type": "adaptive"},
            "output_config": {"effort": "medium"},
            "system": [{
                "type": "text",
                "text": f"Claim {c['id']}\n\n{manual}",
                "cache_control": {"type": "ephemeral"},
            }],
            "tools": terminal_tools,
            "messages": [{"role": "user", "content": c["casefile"]}],
        },
    }
    for c in claims
])
verdicts = [r.result.message for r in client.messages.batches.results(batch.id)]
```

**Blocking: the claim ID sits above the cache breakpoint.** A breakpoint marks the end of the prefix to reuse, and per-claim text there makes every prefix different. Move the ID into the user turn.

**Blocking: nothing waits for completion.** Poll `client.messages.batches.retrieve(batch.id).processing_status` until it is `"ended"` before iterating results.

**Blocking: results are unchecked.** Confirm `r.result.type == "succeeded"` before reading `r.result.message`, and key each outcome by `r.custom_id`.

**Approved: thinking settings.** Adaptive thinking, medium effort and a 16,000-token `max_tokens` match the batched Sonnet request in the Claude Cookbook cost-optimization guide (August 2026). The generous limit exists because a single request holds the thinking that a loop would have spread across turns. Keep `tool_choice` out as well, since forcing a tool call suppresses the thinking pass.

**Note for the cost forecast.** Even with a clean prefix, cache hits inside a batch are best effort, because the requests run concurrently. In that guide, one trial read the shared prefix and cost $0.0060 per task, and another mostly rewrote it and cost $0.0194 per task.